**Q: My understanding is that missing a "should" in an RFP costs points, while missing a "must" usually gets you thrown out. Correct?**

That matches the go/no-go reference in the grant-rfp-writer skill, which ships in Anthropic's Small Business plugin. According to it, evaluators are usually required to reject a bid that misses a "must," and they are merely allowed to score down a bid that misses a "should."

The reference warns that reversing the two is costly in both directions. A bidder who treats a "should" as fatal kills a bid that was winnable. A bidder who treats a "must" as negotiable wastes an evening on a bid that was already dead.